Handing the Anthropic Go SDK a function that fetches a SPIFFE JWT-SVID (a signed workload identity token) lets it authenticate to the Claude API through Workload Identity Federation. The Messages call itself is unchanged. The function, here `fetchJWTSVID` with signature `func(ctx context.Context) (string, error)`, travels with four IDs read from environment variables, and `anthropic.NewClient` receives them all through `option.WithFederationTokenProvider`.

```go
// module: github.com/anthropics/anthropic-sdk-go/v2
client := anthropic.NewClient(
	option.WithFederationTokenProvider(fetchJWTSVID, option.FederationOptions{
		FederationRuleID: os.Getenv("ANTHROPIC_FEDERATION_RULE_ID"),
		OrganizationID:   os.Getenv("ANTHROPIC_ORGANIZATION_ID"),
		ServiceAccountID: os.Getenv("ANTHROPIC_SERVICE_ACCOUNT_ID"),
		WorkspaceID:      os.Getenv("ANTHROPIC_WORKSPACE_ID"),
	}),
)

message, err := client.Messages.New(ctx, anthropic.MessageNewParams{
	Model:     anthropic.ModelClaudeOpus5_6,
	MaxTokens: 1024,
	Messages: []anthropic.MessageParam{
		anthropic.NewUserMessage(anthropic.NewTextBlock("Hello, Claude")),
	},
})
```